You can get a new workspace on Enterprise Frontier Safeguards (beta) with your own Amazon S3 bucket in a single Claude Admin API call, and this holds even for an organization with Legacy Zero Data Retention (ZDR). Creating it this way doesn't remove the delay before the attach takes effect. The method is to put the storage settings you would use for an attach into the Create Workspace request, under `inference_data_privacy`. That name is spelled `InferenceDataPrivacy` in the C# and Go SDKs and `inferenceDataPrivacy` in the Java and PHP SDKs.